Late on a Friday, a release engineer named Jonas notices that a run was started from the wrong branch on Bitrise, the mobile CI/CD (continuous integration and delivery) platform. He wants it stopped, he suspects the cached data is stale, and he has been meaning to have Bitrise call out to another system his team uses.

The Bitrise MCP plugin in the Claude marketplace lists tools for each of these needs. Stopping work is split in two: `abort_build` is for a build and `abort_pipeline` is for a pipeline, so the right one depends on what Jonas started. For caches, the list has `delete_all_cache_items`, whose name refers to all cache items. For the call to another system, known as a webhook, there is `create_outgoing_webhook`. These tools are how the Bitrise MCP Server exposes those actions to an AI assistant.